Quick replies matter to a sports-commentary app, so its Claude API requests turn on fast mode with this setting:

```json
{"speed": "fast"}
```

When a request is declined, the developer's own code copies the body, changes the model and resends it. She hasn't checked whether the second model can run that way for her.

A fallback model, meaning the model that takes over a refused request, validates the retry like any other request, and `speed` is one of the settings that depend on the model. In her own retry she deletes `speed: "fast"` unless she has fast mode on that fallback model. Having it on the model she first requested doesn't settle the matter.

If the retry also redeems fallback credit with a token, she changes only what the credit's fields-that-must-match rules allow.